**Failing a CI job on Claude Code plugin warnings**

To make CI reject a Claude Code plugin that merely has warnings, such as a manifest field that is unknown or a `version` that is missing, the validation run must exit with code 1 on them. Adding `--strict` to the validate command does that:

```bash
claude plugin validate --strict ./your-plugin
```

When nothing is wrong, the output is `✔ Validation passed`. Authors who deliberately left `version` out of `plugin.json` should run the command without `--strict`, since the flag would fail them for that choice.